In a warehouse, `claude-sonnet-5-5` prints shipping labels through an old desktop program: click the weight field, type the weight, press Print. After switching on faster starts, the developer wrapped every action in a lock, worried that Print might fire before the weight was typed.

The SDK computer toolset (beta, in Python and TypeScript) already guarantees that order, and so does the browser toolset. A toolset runs one call at a time, following the order in which Claude wrote them. When a call fails, that toolset's later calls in the same turn are stopped, so a failed attempt to type the weight keeps Print from running.

Early start, set with `run_tools_eagerly=True` and `stream=True` on the tool runner (TypeScript: `runToolsEagerly: true`, `stream: true`), keeps both rules. It only allows a call to begin while the response is still streaming.